Hosts in one Docker Compose deployment of a Claude Enterprise MCP tunnel can end up with different server certificate dates. Under the setup token or your own CA options, renewal happens on the first host alone, on the daily schedule created at setup, and each new certificate must be copied to hosts added later. To spot a host that was missed, go to its deployment directory and inspect `data/tls.crt`:

```bash
sudo openssl x509 -in data/tls.crt -noout -enddate
```